**Q: What are the tool names for creating transactions in Meridian Connector for QuickBooks, and is there one for removing a transaction?**

Meridian Connector for QuickBooks, the Claude marketplace plugin for making changes to QuickBooks Online from within Claude, lists these among its transaction-creation tools:

- `create_bill`
- `create_bill_payment`
- `create_deposit`
- `create_expense`
- `create_invoice`
- `create_journal_entry`
- `create_sales_receipt`
- `create_vendor_credit`

Each name starts with `create_` and ends with the kind of transaction, so bills and bill payments have separate tools, as do invoices and sales receipts. For removal, the connector also has `delete_transaction`, whose name does not point to any one transaction type.